**New to Claude Desktop here. I set up an SSH connection a while back and can't remember what host or key I typed in. How do I get back to those fields?**

The settings are reached from the environment selector in Claude Desktop:

1. Open the environment selector.
2. Hover over your connection, listed under **SSH** or **Other machines**.
3. Click the gear icon.
4. Select **Edit connection…** if you see it.

The settings hold the **SSH host**, **SSH port** and **SSH key (optional)** values. You need those to build an `ssh -v` command for a terminal test, and **SSH host** and **SSH key (optional)** are the fields to correct when the remote machine doesn't accept your key.